A legal operations specialist added his team's document storage to a configuration file last week. He expects setup to treat it as working, since it is right there in the list.

The cold-start-interview skill of Anthropic's Commercial Counsel plugin (`commercial-legal`, in anthropics/claude-for-legal) does not take the list as proof. It separates two states. A connector listed in `.mcp.json` is *available*. A connector that actually responds is *connected*. According to the skill, "These are different, and confusing them destroys trust."

So the skill tells Claude to test each connector the plugin uses, where it can, by calling a simple MCP tool such as a list or a search. The ✓ mark goes only on a successful response. The rule is stated flatly: "Never report ✓ based on configuration alone." His entry in the file earns a ✓ only once the call succeeds.